Picture a service with two code paths, one requesting `claude-3-haiku-20240307` and the other requesting `claude-3-5-haiku-20241022`. On the Claude API, each path now receives a 404 `not_found_error` from the Messages API, because the first model (Claude Haiku 3) was retired on April 20, 2026 and the second (Claude Haiku 3.5) on February 19, 2026. Swapping one old ID for the other repairs nothing. Both paths can converge on the model that Anthropic recommends for each of them, `claude-haiku-4-5-20251001`.